# How to prepare unattended Claude Code runs for version 2.1.359

Scripts that call `claude -p`, apps built on the SDK, and the GitHub Action all met new behavior in Claude Code 2.1.359 (January 5, 2027). Work through these steps.

1. **Decide whether a run may cross accounts.** With telemetry or feature flags off, `claude -p` began stopping before it continues a session that belongs to another account. Pass `--allow-account-switch` when the switch is intended:

   ```bash
   claude -p --resume <id> --allow-account-switch
   ```

   Terminal sessions under the same condition began asking before they continue on another account, and `CLAUDE_CODE_DISABLE_ACCOUNT_DIALOG=1` turns that question off.

2. **Review Bash commands with unusual syntax.** In SDK apps and the GitHub Action, outside auto mode, a command with rare syntax such as `{{json .State}}` started going to `canUseTool` or being denied. A matching allow rule no longer settled the matter.

3. **Allow time for server-managed settings.** The first request began waiting up to 30 seconds for server-managed settings that set `ANTHROPIC_BASE_URL`, `ANTHROPIC_API_KEY`, `ANTHROPIC_AUTH_TOKEN` or a cloud provider. Where those settings set `ANTHROPIC_BASE_URL`, a cloud provider or an API key, a session stopped with an error until they loaded.

4. **Choose a search limit.** The default limit on WebSearch calls rose from 200 to 1,000. A job that should keep the earlier ceiling can set it with an environment variable:

   ```bash
   export CLAUDE_CODE_MAX_WEB_SEARCHES_PER_SESSION=200
   ```